The `pia-generation` skill in the privacy-legal plugin of anthropics/claude-for-legal begins by loading the team's house style for Privacy Impact Assessments (PIAs), meaning the trigger, structure, depth and sign-off, from this file:

```
~/.claude/plugins/config/claude-for-legal/privacy-legal/CLAUDE.md
```

It then checks whether a PIA is actually needed and runs an intake of product-team questions. Next it writes the PIA in house format, including a privacy policy consistency check. The output carries a conditions list with named owners and is routed for sign-off.